**Design note: what happens to Agent SDK hooks under Claude Code hook policy**

An application built on the Agent SDK can register hook callbacks in process. It may also run on machines where an administrator deploys managed settings that restrict hooks. This note records which hooks survive in each case.

*Administrator sets `allowManagedHooksOnly` to `true`.* The in-process SDK hooks run, alongside hooks from managed settings and hooks from plugins force-enabled through managed `enabledPlugins`. No other hooks run.

*Administrator sets `disableAllHooks` to `true` in managed settings.* Every configured hook stops, managed hooks included. Hooks the SDK registers in process continue, provided Claude Code is v2.1.242 or later.

*A developer sets `disableAllHooks` to `true` in a non-managed settings file.* Project and local hooks stop, and in most cases user and plugin hooks do too. SDK hooks, managed hooks, and hooks of force-enabled plugins keep running.

*The application passes `disableAllHooks` in the SDK's `managedSettings` option.* This path needs Claude Code v2.1.309 or later. On a machine with administrator-deployed managed settings, Claude Code ignores the key unless the administrator lets an embedding host add policy. Where it does apply, user, project, local, and plugin hooks stop, along with any hooks given in the SDK's `settings` option. The administrator's managed hooks, force-enabled plugins' hooks, and the application's SDK hook callbacks are left running.

One design consequence concerns where the application defines its own hooks. Hooks placed in the `settings` option are stopped by the application's own `managedSettings` switch, whereas hook callbacks are not. The application also cannot use `managedSettings` to silence an administrator's managed hooks.